Nadia, a research software engineer, installed a plugin into Claude Code a minute ago and closed the terminal before reading the result. She wants to be sure it is switched on, and she also wants to see whether its one skill came along.

Two Claude Code shell commands settle both questions:

```bash
claude plugin list
claude plugin details my-first-plugin
```

The first lists installed plugins. For a plugin named `my-first-plugin` installed from a marketplace (a plugin catalog) named `my-marketplace`, the output shows `my-first-plugin@my-marketplace` with `Status: ✔ enabled`. The second shows what that plugin loaded. Its `Component inventory` section reads `Skills (1)  hello` for this plugin, which has a single skill named `hello`. With the status enabled and the skill in the inventory, Nadia can start a session and run it as `/my-first-plugin:hello`.